**I'm new to administering Claude Desktop. Can the app remind people to sign in again before their identity provider login runs out?**

Yes. Claude Desktop on 3P has a managed-configuration key for this, `inferenceSessionLifetimeSec`, which appears in the app as "Sign-in session lifetime". Its value is the number of seconds that your identity provider keeps a sign-in valid, and the app shows a re-authenticate banner before that time is up.

The value must be an integer of 1 or more, and the unit is seconds. If your identity provider keeps sign-ins valid for eight hours, for example, you would enter 28800. The key has been available since version 1.14271.0, belongs to the Connection category, and also works with the Admin Console.